The generated-cases check in Claude Platform's eval health checklist is summed up as "fix the generator, not the filter." It applies when an eval's cases come from a pipeline. Problems visible in the pipeline's output are symptoms of something upstream, and patching individual items leaves siblings of the same bug in the set. The recommended response is to adjust the generator and regenerate the cases.